"AI's impact and your discipline" is a lesson in the Claude Academy course on teaching AI Fluency. Its subject is the way AI affects different academic disciplines in unique ways, and it examines that effect across three areas of an educator's work: curriculum, pedagogy, and assessment. The lesson consists of a video, a set of key takeaways, and an exercise carried out in conversation with Claude.